A commercial director explains her pricing: a standard profit share on most work, less for one large account, more on prototypes, and one odd exception that depends on something else entirely. The Claude for Manufacturing plugin records margin rules in the JSON shape of `MFG_MARGIN_RULES`, which has a `default` plus `by_customer` and `by_job_type` overrides. Each number is a fraction of price.

```json
{"default":0.32,"by_customer":{"EXAMPLE-AEROSPACE":0.28},"by_job_type":{"prototype":0.45}}
```

Her first three rules map onto those three keys, as in this example from the plugin's config profile. The exception does not, and the profile says what happens to it: a rule the plant states that does not fit the shape is recorded as said and put on the gaps list, the list of open setup items. It is never forced into the JSON.